A product lawyer setting up Anthropic's product-legal plugin can expect a short stretch on marketing copy, 1-2 minutes, between two longer ones of 3-4 minutes each: one on how launch review works at the company and one on gathering past launch reviews as seed documents. Those estimates belong to Part 3, Part 2 and Part 4 respectively of `cold-start-interview`, the plugin's onboarding skill in the claude-for-legal repository on GitHub.